MG-DX's tech lead is the speaker in a Code with Claude session about CyberAgent. In the session, the tech lead shares how they redesigned their development process around AI as a default assumption. The session description places the talk against the background of CyberAgent's organization-wide adoption of AI agents, Claude Code among them.